Codetenet is a plugin in the Claude marketplace, and its maker is Kasadara Technology Solutions. The listing files it under two categories, Engineering and Code. Its developer tier is shown as Verified, the tier for plugins that come from developers whose identity Anthropic has verified. The plugin contains a software engineering skill for AI coding agents.